The `modernize-brief` command of the code-modernization plugin begins by having Claude read its inputs from `analysis/$system/`: `ASSESSMENT.md`, `topology.json` and the `.mmd` files beside it. `TOPOLOGY.html` is never read, since it is a viewer with the data minified inside. `BUSINESS_RULES.md` is read as well, unless the move is an uplift, meaning a newer version of the same technology. An uplift keeps the code, so its Behavior Contract (the behavior the new code must match) is the recorded baseline. When a required file is missing, Claude is told to say so and stop.